A real M&A data room, fetched from public SEC EDGAR filings, serves as the worked example for turning a body of documents into a wiki with Claude Managed Agents. A single dynamic workflow run does the extracting, resolving and consolidating, so the corpus is distilled just once, and the result is a versioned memory-store knowledge wiki for the deal room. This project appears in Anthropic's claude-quickstarts repository under the name Managed Agents: Knowledge Wiki.